claude-haiku-4-5-20251001 and claude-haiku-5-5 are the two Haiku models that can be given file viewing and editing on Claude Platform. Four Sonnet models qualify as well: claude-sonnet-4-6, claude-sonnet-5, claude-sonnet-5-5 and claude-sonnet-5-6. The Opus family contributes seven, namely claude-opus-4-5-20251101, claude-opus-4-6, claude-opus-4-7, claude-opus-4-8, claude-opus-5, claude-opus-5-5 and claude-opus-5-6. The feature that all of them support is the Anthropic-defined text editor tool, supplied in a Messages API request as `str_replace_based_edit_tool`.